Two defaults combine when a Claude API request to Opus 5+ or Sonnet 5+ carries no `thinking` parameter. The thinking mode defaults to adaptive, and the `display` field defaults to omitted. The outcome is adaptive thinking with empty thinking text. Relying on the defaults therefore never shows a summary on these models. A Python SDK caller who wants one writes out the parameter in full, with both fields, and passes it as the `thinking` argument of `client.messages.stream()`.

```python
thinking={"type": "adaptive", "display": "summarized"}
```